Aiko's design-review assistant asked a partner's server for several kinds of updates, but only one kind ever shows up. She wants to know whether the others are lost or were never promised.

In the Model Context Protocol (MCP), version 2026-07-28, the answer is in the acknowledgment. An MCP client requests event types through the `notifications` filter of `subscriptions/listen`. The MCP server replies with `notifications/subscriptions/acknowledged`, whose own `notifications` field reflects the subset of that filter that the server agreed to honor. Unsupported notification types are omitted.

```json
{
  "jsonrpc": "2.0",
  "method": "notifications/subscriptions/acknowledged",
  "params": {
    "_meta": {
      "io.modelcontextprotocol/subscriptionId": 4
    },
    "notifications": {
      "toolsListChanged": true
    }
  }
}
```

This server agreed to report tool list changes for subscription `4`. Aiko compares the field with what she requested, and any type missing from it is one that the server did not agree to send.